**Who can pass a rule that checks no subject?**

The ability to register a service app in Okta can turn into access to the Claude API. It happens when an Anthropic Workload Identity Federation rule trusts an Okta authorization server but says nothing about the token's subject. Because service apps on one server all present an identical issuer, such a rule accepts each of them, including apps created by teams it was never meant for, and those teams could receive a federated Anthropic token. The missing field in such a rule is `subject_prefix`.